`inbox/receipts.jsonl`, the sample data file of the Gate expense-approver example in Anthropic's Claude Managed Agents cookbooks, contains twelve receipts designed to hit every branch of the policy in `policy.yaml`. A handful should auto-approve cleanly. One has no receipt image where the policy demands one. A couple fall in the manager-approval band, and two are over the threshold. One is a travel charge that always escalates regardless of amount, and one carries a deliberately ambiguous category.